Choosing a Claude 5-series model for a long agent loop? The server can hold the conversation between turns for `claude-mythos-5-2`, `claude-mythos-5-1`, `claude-mythos-5`, `claude-fable-5-2`, `claude-fable-5-1`, `claude-fable-5`, `claude-haiku-5-5`, `claude-sonnet-5-6`, `claude-sonnet-5-5`, `claude-sonnet-5`, `claude-opus-5-6`, `claude-opus-5-5` and `claude-opus-5`. The same holds for `claude-mythos-preview`. Each of these models supports message threads, the Messages API beta turned on with the `thread` parameter and the `message-threads-2026-08-12` header.